**Running a Claude Code command that browsing the menu never shows**

Scrolling through Claude Code's `/` menu doesn't reveal every command you can run. A small number are deliberately withheld from the list even though they work. To use one, type its complete name: the menu entry appears at that point, and sending the complete name executes it. These are Claude Code's hidden commands, and `/heapdump` is one of them.